A podcast transcription-tagging app keeps a progress table of batch jobs. After a user shelves a project mid-job, the row says "in progress" forever, because the listener never hears that the job finished.

The app runs on Claude Managed Agents (beta) with dynamic workflows, in which a workflow run is a job the agent spreads over threads in phases. When the server accepts an archive of the session, every run still open ends with `result.type: "stopped"`. The closing events do not reach the stream, though: neither the run's `workflow_run.status_ended` nor the `phase_ended` of a phase left open. To close the row, list the session's events after the archive and read them there.

Delete leaves less behind. After an accepted delete, no `workflow_run` event reports that the session's runs ended, so the app has to close those rows on its own.